Thousands of riders message a bike-share support bot each day, in separate short conversations. Every Claude API call bills the same system prompt and tool definitions again, and the system prompt also carries a line of live dock availability.

Prompt caching addresses a system prompt and tools that repeat on every call. The developer starts with automatic caching. An explicit breakpoint, the marker for where the cached content ends, is then added on the static prefix in two situations: when many independent conversations share that prefix, as these riders' chats do, or when layers of the prefix change at different rates.

The dock availability line has to move. Anything dynamic that sits above the breakpoint defeats the cache, so that content belongs in the user turn, leaving the system prompt and tools unchanged from call to call.